**Mid-migration to Claude Fable 5.2, two things keep coming up: what exactly the API specifies, and what has been updated in it. Same page for both?**

They live in two places. For detailed specifications of the Claude API, check the API overview. For API updates, review the Claude Platform release notes. Put simply, "how is this specified?" goes to the API overview and "what was updated?" goes to the release notes. Both supplement the model guide, which in your case is the Claude Fable 5.2 and Claude Mythos 5.2 migration guide. The same split holds for a move to Claude Opus 5.6, Claude Sonnet 5.6 or Claude Haiku 5.5.